**Last I heard, PDFs on the Claude API were a beta thing for one or two models. Still true? And what's the data retention status?**

That picture doesn't match the current state. PDF support has stable status, and every active Claude model can process PDFs. The supported list spans model families and includes `claude-opus-5-6`, `claude-sonnet-5-6`, `claude-haiku-5-5`, `claude-fable-5-2`, and earlier models such as `claude-haiku-4-5-20251001` and `claude-opus-4-5-20251101`.

As for retention, the feature is eligible for zero data retention (ZDR), with one qualifier: restrictions apply to Covered Models. If you rely on ZDR, check whether the model you plan to call is a Covered Model before assuming the eligibility applies without limits.